# "This workspace isn't set up for your Claude organization yet"

"This workspace isn't set up for your Claude organization yet" is the title of Claude Tag's organization-mismatch DM when the Slack workspace is covered by an Enterprise Grid pairing and isn't paired on its own. Claude sends it after a person selects **Connect Claude account** and signs in with an account from a different Claude organization. The DM adds that a Slack admin of the workspace can run `@Claude connect` to pair that one workspace with the person's organization.